To keep a grant-finding agent from running up a large bill, a nonprofit's developer wrote a script that reads the session's cost in a loop and shuts the session down once the figure passes five dollars.

Claude Managed Agents (beta) has a built-in replacement: a session budget, which is a hard dollar cap enforced at public list rates. Setting a budget is the way to enforce a spend limit, in place of polling usage and stopping the session from outside. The budget's amount is expressed in cents, so a five-dollar cap is `"500"`.

The platform prices the session's consumption continuously. Once the session's list cost reaches the cap, each thread is paused before its next model request. When a thread pauses at the budget, the session emits a `session.usage` event whose snapshot holds the current `usage` totals along with the `budget`.